`web_fetch` is a tool that can be included in requests sent through the Message Batches API on Claude Platform. It lets Claude retrieve full content from specified webpages and PDF documents, and that ability is not limited to regular Messages API requests. Fetch calls made in a batch are priced the same as fetch calls in a regular request.